**`getOrganization` check in the Small Business plugin**

`getOrganization` is the Zoho call that returns the company name, and Anthropic's Small Business plugin uses it as an identity check. The plugin's `crm-of-record.md` tells skills to verify the organization before any CRM record contributes to an answer. If the returned name doesn't match the business the skill is working for, the skill is to stop and say so rather than report another company's pipeline.